**Porting guide: beta calls across the Claude client SDKs**

A team that maintains Claude API clients in several languages needs two spellings per language to use betas, the experimental features that are not yet in the standard API. The first is the beta namespace, the part of the client used to call the API with beta features enabled. The second is the list of beta names. In the table, `feature1` and `feature2` stand for real names.

| Language | Beta namespace | Enabling two betas |
| --- | --- | --- |
| Python | `client.beta` | `betas=["feature1", "feature2"]` |
| TypeScript | `client.beta` | `betas: ["feature1", "feature2"]` |
| Ruby | `client.beta` | `betas: ["feature1", "feature2"]` |
| PHP | `$client->beta` | `betas: ['feature1', 'feature2']` |
| C# | `client.Beta` | `Betas = ["feature1", "feature2"]` |
| Go | `client.Beta` | `Betas: []anthropic.AnthropicBeta{"feature1", "feature2"}` |
| Java | `client.beta()` | `.addBeta("feature1").addBeta("feature2")` |
| Rust | `client.beta()` | `.betas(["feature1", "feature2"])` |

Three details deserve attention during a port. C# and Go capitalize both identifiers, giving `Beta` and `Betas`. Java and Rust reach the namespace with parentheses, as `client.beta()`. Rust accepts a beta name through `.add_beta()`, its counterpart to Java's `.addBeta()`, and uses `.betas()` for a list.

None of the ported clients has to build the `anthropic-beta` HTTP header. Every SDK turns the names it receives into that header and sends it.

The namespace does one more job. Some beta APIs, such as those for agents, sessions, environments, tunnels and memory stores, require their own beta header on every request, and the namespace attaches the correct one for each endpoint automatically. Code ported from raw HTTP to an SDK's beta namespace can therefore drop its hand-written endpoint headers. They are added manually only in raw HTTP requests.